The Zoho Bigin connector for Claude, listed in the Claude marketplace as Bigin by Zoho CRM, can help track deal stages and sales activities. Its listing also credits it with helping manage tasks, notes and follow-ups, and with updating sales records so that pipeline data stays current. These sit alongside the connector's broader role of managing a sales pipeline through AI.